**Honestly I'm a bit lost among all the ways to customize Claude Code. Do I have to pick just one of CLAUDE.md, output styles and hooks?**

You don't have to choose, because Claude Code's customization features work together. One sensible arrangement gives each feature its own job:

- **CLAUDE.md** carries what Claude should know, such as your project's conventions, commands, and structure. It stays loaded under any output style.
- **An output style** governs how Claude responds, meaning its role, tone, and format across the session.
- **A hook** covers whatever has to be guaranteed, since Claude Code runs it at a lifecycle event without relying on Claude to follow an instruction.

For instance, you could describe the codebase in CLAUDE.md, select the built-in Concise style for shorter responses, and add a hook that formats files after each edit.